A sales operations analyst at an insurance brokerage is writing a one-page guide for agents and wants the exact names of the actions an AI assistant can take on prospects and to-do items. The brokerage uses the Supersei sales CRM, and the Supersei CRM connector publishes its tools, the named actions available to Claude, on its Claude marketplace page. For leads (prospective customers), they include `create_lead`, `assign_lead`, `change_lead_stage`, `add_lead_flags`, `add_note`, `bulk_delete_leads` and `bulk_enroll_in_sequence`. Tasks and meetings have `complete_task`, `cancel_task` and `cancel_meeting`. Campaigns have `create_email_campaign` and `cancel_campaign`, and the list also holds `create_custom_field` and `create_company`. The analyst's guide can add that agents ask in plain language, and that the listing says bulk actions need a confirmed count.